**Design note: an MCP server that will be listed in `claude_desktop_config.json`**

*Context.* A team is building an MCP server, a program that gives Claude external tools. Users will register it in `claude_desktop_config.json`, the MCP configuration of the Claude Desktop app. The draft design listens on one fixed port, takes a lock file at startup, and writes to a single data file.

*Constraint 1: the server isn't a singleton.* Claude Desktop can have several copies of the same server running at once. For example, chat can get one copy while Cowork and the Code tab (Claude Code inside the app) get another. A fixed port, a lock file, a data file, and background sync are the four things that need checking, and the draft uses three of them. The design has to change so that copies can run side by side.

*Constraint 2: the host machine varies.* Local Code tab sessions load the server next to those from `~/.claude.json` and `.mcp.json`. A WSL session also loads it, except when that session lacks connectors, and the server then runs on Windows. In an SSH session, most servers from this file start on the remote machine. The design therefore shouldn't assume that the server runs in the same place for every session type.

*Constraint 3: terminal users need an extra step.* The standalone Claude Code CLI won't load the server from `claude_desktop_config.json`. The install instructions should tell macOS and WSL users to run the following, which copies the servers into `~/.claude.json`:

```bash
claude mcp add-from-claude-desktop
```

*Decision.* The team reworks the port, lock file, and data file handling before release and tests with more than one copy running.